Race-day results for a marathon timing company pass through an agent that runs a cleanup script, queries a connected MCP server for runner registrations, and calls the company's own certificate generator. A new hire drawing the architecture needs to know where each call executes.

Claude Managed Agents answers by tool type:

- **Prebuilt Claude Agent tools** (`agent_toolset_20260401`), such as `bash` for the cleanup script, are run by Anthropic. The exception is a `self_hosted` environment, where the company's worker supplies and runs the file and bash tools. `web_search` and `web_fetch` always run on Anthropic's servers.
- **MCP tools** (`mcp_toolset`), such as the registration query, are run by Anthropic's orchestration layer.
- **Custom tools**, such as the certificate generator, are run by the company's application, which handles the call and returns the result.

In a `cloud` environment, only the certificate generator executes in code that the timing company operates as a tool runner.